A quilt design app's Python developer wraps every reply to Claude Opus 5.5 in `str()`. Confirmations of clicks look fine, but screen captures go out as one long run of base64 characters instead of a picture.

A `tool_result` for the computer use tool (`computer_toolset_20260801`) accepts two kinds of `content`. A plain string suits actions like clicking and typing, such as "clicked at (x, y)" or "typed: text". A list of content blocks is the other form, and the `screenshot` member uses it to return an `image` block:

```python
def capture_screenshot() -> list[ImageBlockParam]:
    return [
        {
            "type": "image",
            "source": {
                "type": "base64",
                "media_type": "image/png",
                "data": png_base64,  # the captured PNG, base64-encoded
            },
        }
    ]
```

The handler's return value is assigned to `content` unchanged. The image must already fit the model's size limits, because the API rejects an oversized `tool_result` image with a validation error rather than downscaling it.